Joao Morris writes backend services for a travel booking site. His team has its own naming style for fields, so he gave the user identifier in his Zoom Cobrowse token a house-style name. The token is refused, and no session ever appears.

Claim names are the field names inside a JWT, the signed token that Cobrowse customers and agents use. The Cobrowse runbook in the partner-built Zoom plugin (anthropics/knowledge-work-plugins) says the required claim names must be included exactly, and gives `user_id` as its example, "not custom aliases." The reason is timing: when claim names are wrong, the token is rejected before session logic.

That explains why Joao sees no session activity at all. His fix is to rename the field to `user_id` and check the other required claims for exact spelling too.